An icon resource sometimes comes with no MIME type, or with one too generic to identify the image format. The Model Context Protocol (MCP) 2026-07-28 schema lets the icon description state the type explicitly, with values such as `"image/jpeg"`, `"image/png"`, or `"image/svg+xml"`. This override can be omitted, and it goes in the `mimeType` field of `Icon`.

```json
{
  "src": "https://example.com/logo",
  "mimeType": "image/png"
}
```